The Claude API's Set Workspace Rate Limits endpoint has two path parameters, both strings, in `POST /v1/organizations/workspaces/{workspace_id}/rate_limits/{rate_limit_id}`. The first, `workspace_id`, is the ID of the workspace. The second, `rate_limit_id`, is the `id` of the organization's rate-limit entry for which overrides are being set. The endpoint also accepts an `anthropic-version` header, which is an optional string.